A help desk lead at a university press is preparing for staff questions before Claude gets access to Outlook and OneDrive directly from their computers. She has three items to settle: how people will sign in, what happens at sign-out, and whether administrators can look back at what Claude called. The press deploys Claude Desktop on third-party inference.

The local Microsoft 365 connector, which runs on each user's device as part of the desktop app, has something for each item. The `microsoftAuthBroker` setting chooses how users sign in. The `continuousAccessEvaluation` setting relates to token storage and sign-out, and she reviews it alongside those topics, since this connector acquires and stores tokens on the device. For the third item, administrators can audit the local connector's tool calls.